The session-scoped copy is the version of an uploaded file that Claude Managed Agents makes when a session is created with that file as a resource. It carries its own `file_id`, distinct from the ID that the upload returned. In the TypeScript SDK:

```ts
const uploaded = await client.beta.files.upload({ file })
const session = await client.beta.sessions.create({
  /* ... */
  resources: [{ type: 'file', file_id: uploaded.id, mount_path: '/data.csv' }],
})
// session.resources[0].file_id !== uploaded.id
```

`uploaded.id` continues to refer to the original file, while the mounted resource reports the ID of the copy.